The Zoom Apps SDK is a JavaScript library published on npm under the package name `@zoom/appssdk`. It supplies APIs for web apps that run in Zoom's embedded browser, the browser inside the Zoom client. The `zoom-apps-sdk` skill, a reference in the partner-built Zoom plugin of Anthropic's knowledge-work-plugins repository, describes the API reference as covering more than 100 SDK methods.

```bash
npm install @zoom/appssdk
```